A teacher who receives a differentiated lesson as editable Word files, with no artifact and no Claude Doc alongside them, has been served by a route on which every document takes that one form. That route is the Word path of the k12-lesson-differentiation skill, one of the agent skills included with Claude for Teachers and published in Anthropic's anthropics/k12-teacher-skills repository on GitHub.